A film festival's submission-screening agent gets work in short bursts, so its worker starts when a webhook from Anthropic arrives. The developer has begun threading a secret through three layers of functions in order to confirm that each request is authentic.

That plumbing is unnecessary. With Claude Managed Agents self-hosted sandboxes, where tools run on the festival's own infrastructure, webhook-driven wake verifies signatures with the webhook signing key, a value that begins with `whsec_`. Place it in the handler's environment:

```
ANTHROPIC_WEBHOOK_SIGNING_KEY=whsec_...
```

The SDK reads this variable automatically for `client.beta.webhooks.unwrap()`, a method in the beta namespace, so the handler calls it without passing the key.

This credential has one job, signature verification, and is needed only if webhooks wake the worker. Access to the environment's work queue uses a separate credential, `ANTHROPIC_ENVIRONMENT_KEY`, whose format is `sk-ant-oat01-...`.